Yuki color-codes her Claude Code conversations, one color for frontend and another for database work. A coworker's old notes told her to press the left arrow twice and confirm to push a conversation into the background, but on her machine one press did it.

The notes describe earlier versions, which required two presses with a footer hint and a confirm. From Claude Code v2.1.196, a single `←` press backgrounded a foreground session. The session then appears as a row in agent view, the research-preview screen for background sessions opened with `claude agents`. Her color scheme is covered by a later release: from v2.1.199, backgrounding with `←` or `/background` carried the session's `/color` over to the new row.